# Decision guide: reusing an existing name for a Claude Code skill

A Claude Code skill is a folder with a `SKILL.md` file, invoked as `/name`. Before giving an enterprise, personal or project skill a name that is already in use, find what currently holds that name.

**A bundled skill holds it.** Bundled skills, such as `/doctor` and `/debug`, are prompt-based skills that come with Claude Code. Yours takes over the name unless Claude Code reserves it. Aliases stay with the original: after you add a project `doctor` skill, `/doctor` runs yours and `/checkup` runs the bundled one. In a local terminal session, open `/skills` to verify the result. That list leaves bundled skills out, so a `doctor` entry there isn't the bundled one.

**A built-in command holds it.** Most built-in commands execute fixed logic. Your skill can replace one in a local terminal session, but the command's aliases aren't affected. A project skill called `usage` takes `/usage`, and `/cost` continues to run the built-in command.

**A command file holds it.** Markdown files in `.claude/commands/` are the older format and still work. When such a file and a skill have the same name, the skill is what `/name` runs.

**Another skill of yours or your organization's holds it.** Among the three main locations, the order is enterprise, then personal, then project. A project skill therefore loses to a same-named skill in a teammate's `~/.claude/skills/`, and that personal skill loses to one your organization deploys through the managed settings directory. If everyone on a team must get the project's version of `deploy`, choose a name that isn't used at a higher level.